The hackathon is over, and Derek, who administers his nonprofit's Anthropic organization, has a leftover area that was set up for the event. He expected to find a method that deletes it and cannot.

Workspaces have no delete method in the Anthropic TypeScript SDK; `archive` is the method offered for retiring one. `client.organization.workspaces.archive(workspaceID)` sends POST /v1/organizations/workspaces/{workspace_id}/archive. If Derek wants to look at the workspace first, `retrieve(workspaceID)` sends GET /v1/organizations/workspaces/{workspace_id}. If he decides to keep it with changes, `update(workspaceID, { ...params })` sends POST to /v1/organizations/workspaces/{workspace_id}. All three calls return a `Workspace`, and only `update` takes a params object.

```ts
const workspaces = client.organization.workspaces;

const current = await workspaces.retrieve(workspaceID);
const archived = await workspaces.archive(workspaceID);

// Or keep it and change it:
const updated = await workspaces.update(workspaceID, { ...params });
```